**Charts that the model only hears about**

A sales analytics assistant connects Claude to the company's MCP server through the Claude API's MCP connector. One MCP tool draws charts. As a workaround, the developer had the tool also write a clumsy text description of each chart so that Claude could comment on it.

Images from MCP tools make that description unnecessary. Anthropic launched the feature in beta for the MCP connector on December 18, 2026. When a request carries the `mcp-client-2026-11-21` beta header, Claude receives the images that an MCP tool returns, so it gets the chart itself.

The response also includes those images in the `mcp_tool_result` block, which holds what the tool returned. The developer adds the beta header to the assistant's requests and reads the `mcp_tool_result` block to show users the same chart that Claude received.